**Can a single API report cover Cowork sessions, regular chats and claude.ai projects under one label like a cost code?**

Yes. The Usage and Cost Analytics API can report Claude Enterprise usage and cost by tag, and one report can span claude.ai projects, chats, and sessions in Claude Code and Cowork. A tag is a key with a value, such as `cost_code` set to `CC-4410`. Project tags label projects, while chat and session tags label the work done outside them.

Plan around its status. These reports are in beta and are offered to eligible Claude Enterprise organizations. The beta header for the feature is `analytics-usage-cost-2026-08-24`.